Half a day into scripting a certificate authority (CA), a developer at a climbing gym chain stops to ask whether the work is necessary. The goal is modest: one Linux host running Docker Compose, linking Claude to the route-setting calendar.

For MCP tunnels in Claude Enterprise, your own certificates are meant for four cases:

- The deployment can't be given a setup token or access to `api.anthropic.com`.
- The CA key must stay out of the deployment.
- The stack is deployed with `kubectl apply` or Kustomize.
- Several clusters share one CA.

None of these describes the gym's host, so a setup token is the option to use. With it, the tunnel stack's setup component creates and adds the CA and issues and renews the server certificate, and the CA key is in the deployment. The script can be dropped.